`/design-sync` is the command for syncing a design system with Claude Design, and it is run from Claude Code. A design system is the set of a brand's colors, typography and component patterns. Once the command pulls it in, everything built in Claude Design, the feature for creating visual work by chatting with Claude, starts from the existing components.

```
/design-sync
```

It differs from `/design`, which creates a design in Claude Code.